The approved plan for testing a real-estate listing writer covered 120 cases. A dry run picks up 150, because of a stray folder, and the developer is tempted to shrug and press on.

In the `/claude-api hillclimb` workflow, where a Claude-powered app is improved in rounds against a fixed eval, that mismatch halts the round. Before each full pass, the runner should print the scope it actually resolved:

```
case count × reps × model × estimated cost
```

Reps are the repetitions of each case. The printed scope is compared with the approved plan, and a dry run that resolves a different case count than the plan is a stop, not a warning. The listing writer's pass waits until the extra 30 cases are sorted out. This gate costs at most one case, against a pass that costs all of them.